Someone who keeps relationship data in Cloze and wants to reach it from Claude can look in the Claude Marketplace for the entry labelled Cloze Relationship Management. That entry makes two promises in its own words: secure access to the user's Cloze data, and the ability to take action. The component that it credits with both is the Cloze MCP Server, and the listing itself is titled Cloze MCP.